**Confirming that Claude can reach HubSpot**

After saving a connector, an admin will want proof that Claude Tag can actually use it. Asking Claude to list what it can access gives that proof:

```text
@Claude what can you access from this channel?
```

The message belongs in a fresh thread, inside a channel that has the connector turned on. Seeing HubSpot among the listed items means the Claude Tag HubSpot connector is live.